**Textbook passage: interpreting Linked billing data without overreading it**

An app built on Linked billing (Claude Platform OAuth, beta) often shows each customer's link state beside cost figures. Each customer is represented by a user profile, and several values attached to a profile need careful reading.

Link state comes from the status check, `GET /v1/user_profiles/{id}`. A `connection_status` that is `null` counts as unknown, and so does one with a `type` that the app has never seen. An unfamiliar `last_revoked_reason.type` is treated as though it were `other`.

Cost figures come from the Usage and Cost Analytics API. Calling its usage or cost endpoint with `user_profile_id` as the only grouping, and without `time_bucket_width`, yields one row per profile. Profiles without usage in the chosen time range are left out, so an absent row reflects activity in that range and doesn't replace a status check.

Payment has to be inferred. The API offers neither a field nor a filter for who paid, but the cost endpoint's two amounts respond differently to the payer:

| Field | App's organization pays | Linked customer pays |
| --- | --- | --- |
| `amount` | The cost, measured like **Your spend** in the Claude Console | 0 |
| `list_amount` | List price | List price |

Because `list_amount` is filled in either way, a zero `amount` next to a positive `list_amount` usually indicates that the customer covered everything in that row. The word "usually" is part of the rule, and a dashboard should present the label as an inference.